An infrastructure engineer is invited to a meeting about a new feature's privacy review and wants to come prepared with the right facts about access and storage.

If the team uses the pia-generation skill in Anthropic's claude-for-legal privacy-legal plugin, the "who and where" intake questions tell her what to bring. The skill has Claude get these answers from the product team before writing the Privacy Impact Assessment (PIA):

- Who inside the company can see this data: engineers, support, analysts?
- Are third parties involved, such as vendors, partners or analytics providers?
- Where is it stored, in which region, and on new or existing infrastructure?
- How long is it kept? "Is there a deletion schedule or does it live forever?"

The skill says a conversational approach is fine, so she can expect to talk these through without filling in a form.